The `write:plugins` scope is what a publishing pipeline needs for any change made through the Claude Enterprise Plugins API. It covers these operations:

- creating a plugin or a new version
- changing the version that members are served
- deleting a plugin
- setting or removing installation settings, which control who can use a plugin
- setting a marketplace's default

Reads are excluded. A pipeline that fetches the plugin it has just uploaded must also hold `read:plugins` on its Enterprise Admin API key.